**Where later information belongs in a conversation**

A feature flag flips at turn 15 of a Claude API conversation with Claude Sonnet 5.5, a model with preserved thinking. Rewriting the system prompt or opening message to reflect it would alter history that the existing `thinking` blocks are checked against. The update goes at the end instead, as a newly appended message that states what changed. All append-only fixes share this shape of adding at the tail and leaving the head alone, and they rest on one principle: the transcript is treated as the source of truth.